A developer on a hotel-booking assistant scripts his cluster setup and wants to avoid creating the connection to Claude by hand in the Console. He also needs it to land in his team's workspace.

With programmatic access, the Anthropic Helm chart for MCP tunnels (research preview on Claude Platform) handles this. When `tunnel.id` is empty, the chart's setup component creates the tunnel during install, in the workspace that the Workload Identity Federation rule targets. That is the organization's default workspace unless `api.wif.workspaceId` is set:

```yaml
api:
  wif:
    federationRuleId: "fdrl_..."
    organizationId: "00000000-0000-0000-0000-000000000000"
    workspaceId: "wrkspc_..."

tunnel:
  id: ""
```

For a non-default workspace, the rule's service account must be added to that workspace, because the Tunnels API authorizes against its memberships. The new tunnel's ID and domain are stored in the Kubernetes Secret named `mcp-tunnel`.